**True or false: five claims about Claude Models on Google Cloud (Anthropic managed)**

This offering is the Claude API operated by Anthropic, with access and billing handled by Google Cloud.

**"Claude usage helps draw down our Google Cloud spend commitment."** True. It counts toward the commitment just as other Google Cloud Marketplace purchases do.

**"The Google Cloud bill is the only place to see costs."** False. The Claude Console has **Usage** and **Cost** pages, and the Usage and Cost Analytics API (beta) lets you query usage and cost data.

**"A workspace spend limit is enough to contain a team."** False. IAM roles granted on a project open all of its workspaces to the team. The working approach is a dedicated Google Cloud project for the team, with a limit on that project's Anthropic organization.

**"The Request higher limits form has no place to ask about the monthly spend cap."** False. The Claude Console form has five parts: **Which models?**, **Peak tokens per minute** (**Input** and **Output**), **What are you building, and why do you need higher limits?**, **Expected monthly spend** in whole US dollars, and **Contact email** for a single address. A request for a higher monthly spend cap belongs in the third.

**"Every organization can submit that form."** False. With HIPAA readiness enabled, a zero data retention (ZDR) arrangement, or customer-managed encryption keys (CMEK) turned on, the Rate limits page shows **Contact sales** or the form returns an error when sent. Such an organization contacts its Anthropic account representative or sales at https://claude.com/contact-sales, an option that is also open to any other organization.